The `user_profile_id` variable narrows which Anthropic calls the IAM roles of an Enterprise Frontier Safeguards (EFS) S3 bucket accept. It defaults to an empty string and otherwise starts with `uprof_`. When the bucket serves one customer of a company that offers Claude to its own customers, include it in every Terraform apply, unless your copy has the value written in:

```bash
-var "user_profile_id=<your user profile ID, which that company has>"
```

Set, it limits the roles to calls made for that customer. Empty, the roles accept calls for the entire organization in `organization_id`, possibly including the company's other customers.